**One team here uses Microsoft Foundry, another Google Cloud, a third Amazon Bedrock. Can I tell all of them to standardize on Claude API version `2026-10-21`?**

The Foundry and Google Cloud teams, yes. The Bedrock team needs to look at its models first.

Version `2026-10-21` was made available on the Claude API, Claude Platform on AWS, Claude Models on Google Cloud (Anthropic managed), Claude Models on Google Cloud (Google managed), and Microsoft Foundry. Both Google Cloud offerings are covered, so it doesn't matter which one that team uses.

Amazon Bedrock has a model limit: `2026-10-21` is available there for Claude 4.7 and later models only. For any earlier Claude model on Bedrock, keep the API version you use today. A Bedrock team running a mix of older and newer models can therefore upgrade only the Claude 4.7 and later ones.